The Firebase plugin gives Claude Code access to Firebase tools automatically once it is installed. From then on, users direct those tools with prompts in ordinary language. The plugin's marketplace listing suggests five to try: "Query all users from my Firestore collection", "Show me the latest Cloud Functions logs", "Send a test notification via Cloud Messaging", "Get the Crashlytics issues from the last 24 hours" and "Deploy my Firebase hosting configuration".